**The life of one file in the Claude Files API**

Three paths carry the whole Claude Files API, and following a single file through them covers all five operations. The API is out of beta, so requests need an API key and an `anthropic-version` header such as `2026-10-21`, but no `anthropic-beta` header.

A file enters through the collection path. UploadFile is `POST /v1/files`, and switching the method on that path to `GET` gives ListFiles, which enumerates files.

Once the file has an ID, a second path addresses it individually: `/v1/files/{file_id}`. Reading it with `GET` is the GetFile operation, and the response is metadata about the file rather than the file's data. The SDK makes this plain in its naming, since the method for GetFile is called `retrieve_metadata`.

The data itself is one segment further down. DownloadFile is `GET /v1/files/{file_id}/content`, and a client that forgets the `/content` suffix calls GetFile and receives metadata.

Removal goes back to the second path with a different method. `DELETE /v1/files/{file_id}` is DeleteFile.

In order, the sequence reads:

```
POST   /v1/files                      UploadFile
GET    /v1/files                      ListFiles
GET    /v1/files/{file_id}            GetFile (metadata)
GET    /v1/files/{file_id}/content    DownloadFile
DELETE /v1/files/{file_id}            DeleteFile
```

The first two paths each serve two operations that differ by HTTP method, and the `/content` path serves DownloadFile.